**`tool_choice` types `any` and `tool`: models that reject them**

`any` and `tool` are the two `tool_choice` types that force a tool call in the Claude Messages API. The first forces a call to one of the provided tools, and the second to a named tool. Both return a 400 error on the following models, which don't accept forced calls:

- Claude Fable 5.2 and Claude Fable 5.1
- Claude Mythos 5.2 and Claude Mythos 5.1
- Claude Opus 5.6 and Claude Opus 5.5
- Claude Sonnet 5.6 and Claude Sonnet 5.5